Pages behind a person's sign-in are among those the person can work on with Claude, seen just as they appear to that person. The condition is that the person has first approved the site. This is how Anthropic's Sep 17, 2026 changelog entry describes the built-in browser in Claude Desktop on third-party (3P), the desktop app whose model inference passes through a provider set by the organization.